**When Cognition gets a new model for Devin, do they just go by public leaderboards?**

The process Cognition described to Anthropic centers on its own internal evals, tests that CEO Scott Wu said cover all the different parts of software engineering. One measures how good a model is mechanically at performing an edit in a file. Another checks whether it can locate the right files in the codebase for an issue a user described. End-to-end evals cover what a software engineer would be expected to do. Co-founder and CPO Walden Yan added that this long set of evals gives Cognition confidence that swapping in a new model won't regress any important Devin product behaviors.